**Q: What makes the Claude API turn off an OpenTelemetry destination by itself? Surely one bad response can't do it.**

One kind of response can: a `3xx` redirect. A destination is the OTLP endpoint and credentials that the Claude API uses to send you spans. When that endpoint answers a delivery with a redirect, the API doesn't follow it and disables the destination. Configure the URL that the redirect points to instead.

The second automatic trigger is slower. If every delivery fails for 24 hours, the API disables the destination as well.

To learn which reason applies, hover over **Disabled** in the **Delivery** column on the Console's OpenTelemetry settings page. Fix it promptly, because spans for a disabled destination are dropped and aren't sent later.